**Comparison: a multiagent roster as written and as resolved in Managed Agents**

The beta Managed Agents API describes a multiagent roster, the list of agents and advisors in a multiagent configuration, in two forms. One is the parameter form for an entry, and the other is the resolved form returned on a session.

| | Parameter form | Resolved coordinator form |
|---|---|---|
| Type | `BetaManagedAgentsMultiagentRosterEntryParams` | `BetaManagedAgentsSessionMultiagentCoordinator` |
| Scope | One roster entry | The coordinator topology, with `type: "coordinator"` |
| Agents | An agent ID string, a versioned agent reference (`BetaManagedAgentsAgentParams`), or `self` (`BetaManagedAgentsMultiagentSelfParams`) | `BetaManagedAgentsSessionThreadAgent` entries in the `agents` array |
| Advisors | `BetaManagedAgentsAdvisorParams` | `BetaManagedAgentsAdvisor` entries in the `agents` array |

The parameter form can point to an agent with nothing more than an ID string. The resolved form goes further, because its `agents` array holds the full `agent` definitions that the coordinator may spawn as session threads.

Advisors appear on both sides. A `BetaManagedAgentsAdvisor` has `type: "advisor"` and a `model` string, the advisor model id. It is a platform advisor roster entry, a model that the session's primary thread may consult mid-turn.

The coordinator object is not the only shape that a session can return. `BetaManagedAgentsSessionMultiagent`, the resolved multiagent orchestration configuration on a `session`, is one of two objects. The first is the coordinator topology in the table above. The second is `BetaManagedAgentsSessionMultiagent20261001`, a resolved configuration with three members, as copied to the session at creation.